Claude Code, Anthropic's command line tool for agentic coding, is described in the article "Fix software bugs faster with Claude" (October 28, 2025) as built for autonomous debugging across large codebases. The article says it handles investigations that span multiple files and implements fixes. It lists two requirements for using the tool: installation through npm, and access through either the Claude API or a Claude subscription.